A Claude design system turns out best when its source assets include real examples and not just specs. A finished landing page or marketing site tells Claude more about how a brand feels than a color palette alone does. Iteration helps as well: if Claude's first extraction doesn't capture the brand well, try uploading additional or different assets. Design systems are in beta on Claude's Pro, Max, Team, and Enterprise plans.